**Async tools make overlapping calls possible**

Async tools, an option fixed when a Claude Managed Agents session is created, allow tool calls to run at the same time. Guarding whatever the tools share is the client's job. A lock is one such guard; this Python function uses one so that a person sees a single approval at a time, where `approve` is your own code:

```python
import threading

approval_lock = threading.Lock()

def decide(call) -> str:
    with approval_lock:
        return "allow" if approve(call) else "deny"
```